**Can the Claude Code self-hosted runner orchestrator finish its in-progress work when it gets SIGTERM?**

Yes, up to a time limit that you choose. Claude Code 2.1.299 (October 14, 2026) added the `--shutdown-drain-sec` option to `claude self-hosted-runner orchestrator`. When SIGTERM arrives, the orchestrator stops polling. It then gives the poll in flight and any running spawn hooks up to the given number of seconds to finish.

This example allows 30 seconds:

```
claude self-hosted-runner orchestrator --shutdown-drain-sec 30
```

The number is an upper limit on the wait, so pick one that is long enough for your spawn hooks to complete.